A Claude apps gateway doesn't accept `inferenceModels`, the setting that lists models for Claude Desktop, in the `desktop` block of its policy. As a result, an administrator can't set `behavesAs` or `prefer1m` on a model there. Anyone configuring larger context windows on this kind of gateway follows the separate guidance titled "Extended context in Claude Desktop" instead.